Reading a new user message almost instantly, even behind a system prompt of about 187,000 tokens, is possible when nearly all the input comes from a cache. A four-turn conversation with `claude-sonnet-4-5`, shown in the Claude Cookbook on August 14, 2024, logged 100.0% of the input prompt as cached on its second, third and fourth turns; the first turn only built the cache. The share stayed that high because the code repositioned `cache_control` each turn, which is how prompt caching breakpoints are adjusted in the Claude API.